The algorithmic-art skill in Anthropic's anthropics/skills repository names five craftsmanship criteria for the generative art it asks Claude to make. Balance means complexity without visual noise and order without rigidity. Color Harmony calls for thoughtful palettes, not random RGB values. Composition requires visual hierarchy and flow even in randomness. Performance means smooth execution, optimized for real time if the piece is animated. Reproducibility requires that the same seed, the number that initializes the randomness, always produces identical output.